**Q: My hook kicks off a slow deployment and Claude just sits there until it's done. How do I stop the waiting?**

That pause is the default: on most events, Claude Code hooks block Claude's execution until they complete. For long-running work such as deployments, test suites, or external API calls, add `"async": true` to the hook's configuration. The hook then runs in the background while Claude continues working:

```json
{
  "type": "command",
  "command": "/path/to/run-tests.sh",
  "async": true
}
```

The `async` field is available only on `type: "command"` hooks, the kind that execute a shell command. There is a trade-off too, because a hook running in the background can't block or control Claude's behavior.